After years of staff trainings where teachers sat and listened, an assistant principal wants his upcoming AI session to be different. He wants the kindergarten and fifth-grade teachers alike to try things with their own hands, and he has been sketching a worksheet on the back of a meeting agenda.

The learner workbook in Claude Academy's "AI Fluency for pK-12: Train the Trainer" kit fills that role. It is a hands-on companion to the AI Fluency workshop, and the facilitator hands it to the participating teachers so that they can practice the 4Ds themselves. The deck is what he projects and the facilitator guide is what he reads from, while the workbook is the piece meant for the participants. He finds it in the course's last lesson and gives it to his teachers for the session.